A market-research tool is pricing a plan to drop customer-supplied keys. Its finance sheet assumes that customers will keep paying for everything, including the bulk jobs and the code that the tool runs to draw charts.

That assumption fails for three features. Under Linked billing in Claude Platform OAuth (a Beta Service that can change), Message Batches, Claude Managed Agents and billable code execution can't bill a customer. Once the customer is off their own Claude API key, you pay for them.

A stricter case exists too: an organization that Anthropic has limited to billing customers can't use those three features at all. Before moving anyone, the team should list which of its workloads use Message Batches, Claude Managed Agents or billable code execution, then budget for them, or plan without them if the limit applies.